**Q: Safety assessment committee: it can compare event rates between groups unblinded, correct?**

A: Correct. The FDA Draft Guidance "Safety Assessment for IND Safety Reporting" says this sponsor-chosen committee should perform unblinded comparisons of event rates in the investigational and control groups, as needed. The stated purpose is to let the sponsor meet its obligations under § 312.32(b) and (c). These comparisons form part of how the committee oversees an investigational drug's evolving safety profile for Investigational New Drug (IND) safety reporting. The passage is quoted in a footnote of the Phase 2 and 3 protocol template that comes with the clinical-trial-protocol skill in Anthropic's anthropics/healthcare repository.